A backpacking gear advisor needs two things on screen from one call: a short account of how Claude weighed pack weight against warmth, and the final packing list as it is written. The developer had planned a second request asking Claude to explain itself.

A single streaming request in the Claude API TypeScript SDK covers both:

```typescript
const stream = client.messages.stream({
  model: "claude-opus-5-6",
  max_tokens: 64000,
  thinking: { type: "adaptive", display: "summarized" },
  messages: [{ role: "user", content: "Analyze this problem" }],
});
```

The trip details go in `content`. `type: "adaptive"` is the only thinking type that Claude Opus 5.6 accepts, and `display: "summarized"` opts in to thinking text, which is otherwise empty on this model. Summaries come through `thinking_delta` deltas and the answer through `text_delta` deltas. On Claude Opus 5.6, each summary appears only after its thinking block has finished.